# The plugin list of a Claude Tag Bundle: one field, read whole and written whole

In the Claude Tag API (beta, header `experimental-claude-tag-2026-10-21`, Claude Enterprise organizations only), a Bundle is a package of instructions, repositories, plugins, credentials and domain entries. Its plugins live in a single field, spelled according to the client:

| Client | Field |
| --- | --- |
| JSON | `plugin_ids` |
| Java | `pluginIds` |
| C# | `PluginIds` |
| PHP | `pluginIDs` |
| Go | `PluginIDs` |

Two reads are easy to confuse. The Plugins API supplies your organization's plugin IDs page by page, and organizations with HIPAA readiness enabled can't use it. Get Bundle Plugins answers with one Bundle's full contents, unpaginated.

That second read reports what is stored, not what works. Nothing in it tells you whether a plugin loads. You may find plugins that were hidden from members after being added, plugins that no longer load because they were deleted, withheld by content scanning or hidden along with their marketplace, and entries saved through claude.ai that aren't plugin IDs at all. Each of these can be sent back as it is.

Writing goes through Update Bundle Plugins, whose body allows `plugin_ids` and nothing else. An extra field produces `400`. Sending IDs replaces the stored list, and repeats are ignored. Omitting the field leaves the list alone. An empty list or `null` empties it:

```json
{"plugin_ids": []}
```

The empty list is `[]string{}` in Go, `List.of()` in Java and `--plugin-id '[]'` in the CLI.

Position is only partly under your control. Plugins that survive an update hold their previous order however you arrange them in the request. New plugins go after them, in the sequence you sent.